`prompt` is the `AgentDefinition` field that holds a sub-agent's system prompt in Anthropic's Agent SDK workshop (Python). A sub-agent is a specialist that the main agent delegates to, and the field should be written from that specialist's own perspective, in the form "You are a...". The workshop's translator sets it this way:

```python
prompt=(
    "You are a professional translator. You will receive text "
    "and a target language. Produce an accurate, natural-sounding "
    "translation. Preserve tone and register. If a term doesn't "
    "translate cleanly, use the closest equivalent and note it "
    "in brackets."
),
```